**`mcp__server-name__custom_tool`**

`mcp__server-name__custom_tool` is the example name that the Claude Code Base Action README uses to allow an MCP tool. It follows the form `mcp__<server-name>__<tool>`, with double underscores between the parts. The name appears in the `--allowedTools` list, which can sit alongside `--mcp-config` in the same `claude_args` input of this GitHub Action:

```yaml
- name: Run Claude Code with MCP and custom tools
  uses: anthropics/claude-code-base-action@beta
  with:
    prompt: "Access the custom MCP server and use its tools"
    claude_args: |
      --mcp-config "mcp-config.json"
      --allowedTools "Bash(git:*),Read,mcp__server-name__custom_tool"
    anthropic_api_key: ${{ secrets.ANTHROPIC_API_KEY }}
```